**Search works, fetch is missing, fast mode is out of reach**

One combination of symptoms on a self-hosted Claude Managed Agents server identifies a specific backend. Agents can use `web_search` and async tools, yet they never use `web_fetch` even though their definitions include it, and nothing reports a problem. Fast mode, which agents request by setting `speed` to `"fast"`, cannot be had either. That is the expected behavior when `inference.provider`, the setting that names the service answering model calls, is `vertex`.